*My manager wants a dollar figure before I test our Claude Fable 5.1 transcripts for invalidated thinking. How do I produce one?*

Multiply the number of requests by their input size at current rates. Fetch those rates fresh rather than quoting remembered ones. Every `/v1/messages` request that `drop_block_probe.py` replays to test preserved thinking is billed, so the total is real money. Get approval once, for the whole measurement budget, before the first run.

Two flags limit a first run: `--max-requests` and `--max-conversations`. Output is kept small because the probe caps `max_tokens` at 16 by default. You can also narrow things down beforehand with `--count-tokens --mode error`, which uses the free `/v1/messages/count_tokens` endpoint to flag broken conversations.